Which model can keep files from one conversation to the next? On Claude Platform, any Claude 4 or later model can. Among the listed IDs, the Opus entries are `claude-opus-5-6`, `claude-opus-5-5`, `claude-opus-5`, `claude-opus-4-8`, `claude-opus-4-7`, `claude-opus-4-6` and `claude-opus-4-5-20251101`. Sonnet appears as `claude-sonnet-5-6`, `claude-sonnet-5-5`, `claude-sonnet-5` and `claude-sonnet-4-6`, and Haiku as `claude-haiku-5-5` and `claude-haiku-4-5-20251001`. Fable contributes `claude-fable-5-2`, `claude-fable-5-1` and `claude-fable-5`, while Mythos contributes `claude-mythos-5-2`, `claude-mythos-5-1`, `claude-mythos-5` and `claude-mythos-preview`. All of these support the memory tool.